A retired teacher is wary of letting any software touch her accounts, and she asks how high its makers set their standard. The answer from Rocket Money, whose financial agent Rowan is built on Claude and reached by text message, came from Aaron Dignan, the company's VP of Product & AI: "We're in finance. Our bar for accuracy needs to be 100%." The reasoning is that an agent moving real money has to be right every time. That requirement shaped how the team built Rowan. The figure is the bar that Dignan says the team must meet.